`capabilities.thinking.types` is a field returned by the Models API on Claude Platform. It reports which `thinking.type` values a given Claude model accepts, with a `supported` flag for each value. Two values matter for turning off thinking, the reasoning Claude does before it answers: `disabled` and `between_tools`. Read the field before sending a Messages API request, because a request that uses a value whose `supported` is `false` returns a 400 error.